To cancel a signature request whose ID is known, a developer uses `cancel_signature_request_on_lumin_by_id`. Looking up a request also works by ID, through `get_signature_request_on_lumin_by_id`, while sending one in the first place is the job of `send_signature_request_on_lumin`. These three signature tools are part of the Lumin extension listed in the Claude marketplace.